Bruce Sharpe is identified as Chief Product Officer at Humach, a customer experience (CX) solutions provider, in the Claude customer case study on the company. He recognized a need to modernize Humach's CX operations in two ways: by introducing real-time insights into customer interactions and by enhancing the company's digital agent layer. The goal was to manage repetitive requests and to empower customer self-service. Humach went on to use Claude in Amazon Bedrock for its platform.